On a new Windows workstation, a QA tester named Lindiwe wants to launch her company's React Native video app on Android from the command line. She has to tell the project where the Android development kit is installed.

The app uses the Zoom Video SDK, and the Zoom plugin's React Native setup guide covers this case. The plugin is partner-built and lives in Anthropic's knowledge-work-plugins repository on GitHub. For command-line runs, the guide says to ensure that the file `android/local.properties` points to the Android SDK directory. The setting is `sdk.dir`, and the guide's Windows example reads:

```properties
sdk.dir=C\:\\Users\\<user>\\AppData\\Local\\Android\\Sdk
```

Two details of that line are easy to miss. The colon after the drive letter is escaped with a backslash, and every backslash between folders is doubled. Lindiwe substitutes her Windows account name for `<user>` and adjusts the path if her SDK sits elsewhere.